**Q: My notes say MCP tool search is opt-in for Claude Desktop behind an LLM gateway. We never set `toolSearchEnabled`, so it's off, right?**

That depends on the app version, and your notes describe the older behavior. On most gateway deployments of Claude Desktop on 3P (third-party deployments), version 18.57950.1 or later has MCP tool search on unless you set `toolSearchEnabled` to `false`. Earlier versions leave it off unless the key is `true`.

So with the key unset, a current install loads MCP tool schemas on demand and sends the tool-search headers and fields to your gateway. Some deployments are exceptions and keep it off by default, for example Microsoft Foundry and a Claude apps gateway whose policy has `code` settings.